**Briefing: the Passport & ID Photo plugin**

Passport & ID Photo is a plugin listed in the Claude marketplace at claude.com/marketplace/plugins/passport-id-photo. It has one job: it makes a passport or ID photo from a picture that the user already has. The picture comes from the user's MegaScenes library, which is the input that the plugin's listing names.

According to the listing, the finished photo has these properties:

- **Background.** The person appears against a plain background, either white or light grey.
- **Framing.** The picture is cropped and sized to a passport or ID format.
- **Resolution.** The result is produced at 300 dpi, meaning 300 dots per inch.

The face is the part that the plugin leaves alone. The listing states it in one sentence: "The face is not retouched." The work is done on the background, the crop and the size of the image, and the person's features are not retouched along the way.

The formats go by country or region, and the listing gives seven of them: US, EU/UK/Italy, Canada, India, China, Japan and Australia. The EU, the UK and Italy appear together as a single entry, written EU/UK/Italy, while each of the other six entries names one country. A user who needs a Canadian photo and a user who needs a Japanese one would both start from a MegaScenes photo, and each result would be cropped and sized to its own format.